A logistics developer, Kwame, wants clients to reuse his Model Context Protocol (MCP) server's tool list for five minutes. He enters 300 as the lifetime, yet clients consider the list stale almost at once.

The field he set, `ttlMs`, counts integer milliseconds, so 300 is under a third of a second. Five minutes is written like this in a `tools/list` result:

```
{ tools: [...], ttlMs: 300000 }
```

MCP proposal SEP-2549 (Final, created 2026-04-09), which introduced this time-to-live (TTL) hint, chose milliseconds over seconds for two reasons. Its authors wanted a single unit for all TTLs across the MCP protocol, and MCP Tasks has use cases for TTLs shorter than one second. Integer milliseconds give that precision while staying simple to implement. The SEP records the design as accepted, and the current MCP specification is the authority on requirements.